**Knowing where Claude Code moved from and to**

A hook script that reacts to a directory move often needs both ends of it: the folder that was left and the folder that was entered. When Claude moves from `/Users/my-project` into its `src` folder, Claude Code sends the hook `"old_cwd": "/Users/my-project"` and `"new_cwd": "/Users/my-project/src"`, alongside the common input fields. A command hook receives this JSON on stdin and can read the destination like this:

```bash
NEW_DIR=$(jq -r .new_cwd)
```

The event that supplies these two fields identifies itself as `"hook_event_name": "CwdChanged"`.